**Review comments: rollout plan for a Claude Code model allowlist**

The plan under review puts this block in server-managed settings, set from the claude.ai admin console, and states that it "covers all Claude Code usage."

```json
{
  "availableModels": ["sonnet", "haiku"]
}
```

The JSON is valid: `availableModels` restricts which models users can select, here to the Sonnet and Haiku families. The coverage claim needs changes.

**Comment 1, build fleet.** These machines get their API keys from an `apiKeyHelper` script. A session can pull settings from the admin console only with an eligible login to our organization or an OAuth token issued for it. API key fleets, whether the key is scripted or configured directly, should receive the allowlist by MDM or a managed settings file. Please add one.

**Comment 2, the team on Amazon Bedrock.** Bedrock is a third-party provider, and for those the allowlist should likewise go out through MDM or managed settings files. Apply the same change if anyone moves to Google Cloud's Agent Platform, Microsoft Foundry or Claude Platform on AWS.

**Comment 3, self-hosted environment.** The cloud sessions that we route there use our own compute, and they also read the managed settings file in the runner image. The plan should say what that file contains. Whether it takes effect depends on how Claude Code combines managed sources, so check those rules before relying on it.

**Comment 4, Claude Tag.** The console list will not reach these sessions: they run in cloud environments without receiving server-managed settings. Inside our self-hosted environment they do read the runner image's managed settings file, which is one more reason to resolve comment 3.